A site reliability engineer for a news-summarizing service works entirely from the command line. His bucket-registration commands needed no special flags, and he is now writing the command that points a workspace at the Google Cloud bucket.

This is the attach step of customer-owned storage in Enterprise Frontier Safeguards (EFS, in beta), which keeps a workspace's Sealed Safety Data in a bucket in your own cloud account. Attach and detach are workspace requests that set `inference_data_privacy`, and the `ant` CLI doesn't add the EFS beta header to them. He has to supply the value with the `--beta` flag:

```bash
--beta efs-2026-10-01
```

The earlier commands were External Storage requests, which act on Anthropic's record of the bucket, and `ant` sends `anthropic-beta: efs-2026-10-01` on those by itself. It also sends his credential and the `anthropic-version` header for him.